**Who pays, and what Claude can reach, when a few people message it together**

If three colleagues bring Claude into one Slack direct message, the organization is billed for what Claude does there. Claude's reach in that conversation comes from the access an admin configured for the workspace and the organization. This differs from a one-to-one DM, which runs on the individual's own claude.ai account with that person's connectors. The arrangement described here is how Claude Tag treats a group DM.